A support engineer at a webinar company is fielding three complaints about a custom Zoom video app: a teammate is confused about authentication, some browser users fail right after entering, and a new bug needs quick triage. She wants to know where each problem should go.

The `build-zoom-video-sdk-app` skill in the Zoom plugin for Claude, from Anthropic's knowledge-work-plugins repository, gives a pointer for each. For OAuth or signatures, it refers to the `zoom-oauth` skill, which covers authentication flows. For pre-join diagnostics on the web, it recommends using `probe-sdk` before the Zoom Video SDK `join()` call, to reduce first-minute failures. For fast troubleshooting, it says to use its 5-Minute Runbook, the file `RUNBOOK.md`, before deep debugging. She can send her teammate to `zoom-oauth`, add `probe-sdk` ahead of `join()`, and start the new bug with the runbook.